A product lead at a developer-tools company knew that many of her business customers also built on Claude Platform. While planning a new login option, she asked whether anything could be connected beyond identity, specifically on the payment side.

Anthropic addresses this in its December 16, 2026 announcement of Sign in with Claude, the beta that lets people create an account or log in with their Claude account. Developers whose customers use Claude Platform can also let eligible organizations link their billing. Two conditions apply: the customers must be Claude Platform users, and the organization must be eligible. This differs from the sign-in itself, which is for account creation and login only and includes no Claude credits or usage from a Claude plan.